The ticket at a coffee roaster reads "turn on attachment screening, five minutes," because the company's server already vets employee prompts to Claude. The developer suspects the switch is not the first step.

She is right. In Claude Enterprise's Inference hooks, file checks (beta) send that AI security server a new message type, the file frame. The protocol tells servers to allow frame types they don't recognize, so an unchanged server normally allows every file, whatever the **Failure handling** setting. The order is:

1. Add rules for the file frame, and keep the server returning verdicts for prompts.
2. Try the rules.
3. Turn on **Check files** and confirm.
4. Change **Largest file size (MB)** or **File verdict timeout (ms)** if needed, then click **Save changes**.